**Can a custom role turn on a feature that's off for the org?**

*My plan was to disable web search company-wide in Claude Enterprise, then grant it back to the research team through a custom role.*

That arrangement won't work. On a Claude Enterprise plan, an Owner or Primary Owner can toggle a feature on or off for the whole organization, and that toggle is the main switch. With a feature disabled there, no custom role is able to grant it. Custom roles act as per-member switches underneath.

Reverse the plan: enable web search at the organization level, then use custom roles to decide which members set to "Custom" get it.